**When a pager key can read incidents but not list services**

Routing by Slack group handles instead of pager escalation policies is the outcome when a read-only pager key gets a 403 on listing services, even though it can read incidents. The fix is to give the key the missing service scope and then regenerate the capability map. Writing down both the effect and the fix, instead of hiding the failed probe, is what the Gaps list of `STACK.md` demonstrates in the fictional run1-webshop example of anthropics/oncall-kit.